**`subscriptions/listen` and its limits for events**

`subscriptions/listen` is the stream on which existing Model Context Protocol (MCP) notifications are delivered, and they arrive only while it is open. SEP-3415 (created 2026-10-05), which defines the Events extension, names two consequences. A client that is not connected receives nothing, and a client that cannot hold a stream open cannot be reached. These notifications also have no cursor, so they cannot be resumed: whatever happens during a disconnect is lost, and the client cannot tell that it missed anything.